`client.files` is the namespace on an `Anthropic` client, imported from `@anthropic-ai/sdk`, that exposes the Claude Files API to TypeScript code. Because the Files API has left beta, calls made through it carry no beta header. The namespace requires SDK version 0.119.0 or later.

```typescript
import Anthropic from "@anthropic-ai/sdk";

const client = new Anthropic();

for await (const f of client.files.list()) {
  console.log(`${f.id}: ${f.filename} (${f.size_bytes} bytes)`);
}
```

The client is constructed with no arguments and lists stored files directly. The Files API is not available on Amazon Bedrock or Google Vertex AI.